Nobody on the veterinary scheduling app's team has ever needed organization-wide powers from a terminal, until today: a developer wants to look over the rules that let outside systems authenticate as the company. Those federation rules belong to Claude Platform's Admin API, and their endpoints reject API keys. They require an `org:admin` OAuth token.

For hands-on work, the `ant` CLI issues that token through an interactive login. Put it under its own profile so that routine commands don't run with elevated access:

```bash
ant profile list   # the active profile is marked *
ant auth login --profile admin --scope "org:admin" --base-url https://api.anthropic.com
```

Run `ant profile list` before logging in and write down which profile carries the `*`. That is the profile to reactivate with `ant profile activate` once the admin work is over.